**Anthropic's advice on unreliable results and invented information**

Anthropic's "Best practices for prompt engineering for 2026" (November 10, 2025) addresses two reliability problems in its troubleshooting list. If a task is too complex and the results are unreliable, the guide advises breaking it into multiple prompts, a technique called chaining, in which each prompt should do one thing well. If the AI makes up information, the guide advises explicitly giving it permission to say "I don't know" when uncertain.